**Right now I ask my Claude Managed Agents agent to paste its results into its last message, and I parse them out. Surely there's a better way to get artifacts back in Python?**

There is. Tell the agent to save its work under `/mnt/session/outputs/`, then list the files tied to that session. The call needs the session's ID in `scope_id` and the beta name `managed-agents-2026-04-01` in `betas`:

```python
files = client.beta.files.list(
    scope_id=session.id,
    betas=["managed-agents-2026-04-01"],
)
outputs = [f for f in files.data if f.downloadable]
```

Keep that filter. Input files that you mounted into the session appear in `files.data` alongside the agent's output, so download only the entries where `downloadable` is true.